A service account's `org:admin` token is a credential that can add, change or delete telemetry destinations. Anthropic's Claude changelog named it on December 16, 2026 as one of the accepted ways to make those modifications, and also described it as a service account's admin token. It differs in this respect from Console API keys, including Admin API keys, which are allowed to view and test telemetry destinations but cannot alter them.